**Lab exercise: from prompt to downloaded file with an Agent Skill**

This exercise uses the Claude Python SDK and Claude Opus 5.6. Agent Skills are bundles of instructions and files for a particular task, and `pptx` is Anthropic's pre-built skill for presentations. You will request a deck through the Messages API and then retrieve it.

**Task 1. Send the request.**

```python
response = client.messages.create(
    model="claude-opus-5-6", max_tokens=16000,
    container={"skills": [{"type": "anthropic", "skill_id": "pptx", "version": "latest"}]},
    tools=[{"type": "code_execution_20260521", "name": "code_execution"}],
    messages=[{"role": "user", "content": "Create a 3-slide presentation on X"}],
)
```

Put your own topic in place of X.

**Task 2. Identify the three required elements.**

*Answer:* The first is the call to `client.messages.create(...)`, made with no beta header. The second is `container`, whose `skills` list selects the skills available inside the execution container. The third is the `code_execution_20260521` entry in `tools`, needed because skills execute through code execution in that container. Every request that uses skills carries all three.

**Task 3. Explain where the deck is after the call returns.**

*Answer:* The `.pptx` file was written inside the container. The response carries a file ID for each generated file.

**Task 4. Retrieve it.** Pass the file ID to the Files API. With `file_id` holding the ID from the response:

```python
client.files.download(file_id)
```

The HTTP equivalent is `GET /v1/files/{id}/content`.

**Extension.** Change `skill_id` to `xlsx` and ask for a spreadsheet. The resulting `.xlsx` file is written in the container and downloaded by its file ID in the same way.